A freelance developer named Tomás maintains an older script for a client's bookshop. Every call it makes to Anthropic's file and skill endpoints carries an extra header, and he wonders whether he has to rush out a fix or whether he can drop it at all.

He can take his time. Anthropic's changelog states that the Files API and the Skills API are out of beta, and that requests to these paths no longer need beta headers:

```
/v1/files
/v1/skills
```

Requests that still send the beta headers keep working, so the client's script continues to run as it is. When Tomás next touches the code, he can delete those headers from calls to `/v1/files` and `/v1/skills`, and any new code he writes for these two endpoints can leave them out from the start.